An IT administrator, Grace, gets two requests in one week. A data team wants its long schema reference available to Claude without it being loaded in every session. The platform team wants its standard instructions and automation on every engineer's machine without asking each person to set them up.

Claude Code has a separate mechanism for each. The schema reference fits a skill: reference material that Claude loads only when it is relevant to the task. The data team can commit it under `.claude/skills/` next to its code.

The platform team's request fits a plugin, a versioned bundle of skills, hooks, and commands that the team owns centrally and can install for everyone through managed settings. A plugin can contain skills, so the two work together. Both move conventions out of always-loaded CLAUDE.md files, which become hard to govern as a codebase grows.